A data engineer reviewing a Claude integration wants to recognize its calls by name, especially those that touch data sources or put results on screen.

The tools of Coefficient SuperAgent, a Claude marketplace data agent for company business data, all begin with the prefix `coeff_`. Those named for data sources and queries include:

```
coeff_connect_data_source
coeff_describe_data_source
coeff_list_data_sources
coeff_query
coeff_fetch
```

Those named for displaying results include:

```
coeff_show_chart
coeff_show_data_table
coeff_list_dashboards
coeff_open_dashboard
```

The display names line up with what SuperAgent's listing describes: results shown as charts, dashboards and data tables in Claude. The shared `coeff_` prefix lets the engineer pick out SuperAgent's tools at a glance.